**I inherited this install and someone may have edited the scheduler config. Can I still count on "128 workflow agents plus 128 other turns"?**

Only if `scheduler.max_concurrent_turns` still has its default value, so check that setting first. On self-hosted Claude Managed Agents, both numbers are stated for the default: each server runs up to 128 dynamic workflow agents at once, in addition to its 128 other turns. Workflow agents are the ones started by a script that an agent writes, a beta feature called dynamic workflows. If a previous operator changed the setting, don't assume those figures describe your server. The sizing advice of 4 vCPUs and 8 GiB per server (plus 1 GiB with the Files API) refers to runs that often approach that default 128.